While registering an app for her university's IT department, Helen reaches the step where she must say which access rights the app will ask for. She plans to read staff profiles and change their settings, and she wonders whether one broad "users" permission will cover both.

The Zoom plugin's Users API reference, in Anthropic's knowledge-work-plugins repository, warns against assuming so. It says that Zoom scope names, the names of the permissions an app requests, are defined per operation and frequently use granular scope names. Two calls on related paths may therefore need different scopes. The reference's tables list only methods, paths, summaries and operation IDs, so it tells developers to check the Zoom API Hub operation page for the exact scopes before implementation. Helen should look up `user` (GET `/users/{userId}`) and `userSettingsUpdate` (PATCH `/users/{userId}/settings`) separately on the API Hub.